ASP.NET/DNN postback portals are the site architecture that GA, NJ, CT, WI, KS, DE and DC use to serve Medicaid policy, according to REFERENCE-DATA.md in the fraud-detection skill of Anthropic's healthcare repository. These portals hide document IDs behind `__doPostBack` calls or dropdowns. Fetching from them takes a browser, `claude-in-chrome`, using `form_input` plus a click, rather than curl. The doc IDs on these portals also rotate.